A GROUP BY clause that omits a non-aggregated column, aggregation at a level other than the grain (level of detail) of the analysis, a percentage built on the wrong or a zero denominator, and a comparison of time periods with unequal lengths are all calculation errors to catch before sharing results. Partial periods should be left out or flagged. These tests appear as the aggregation logic, denominator correctness and date alignment items among the calculation checks of `/validate-data`, a skill in the data plugin of Anthropic's knowledge-work-plugins repository.